**Is outbound federation a per-role toggle?**

*Looked through my Lambda role's settings for "outbound web identity federation" so it can reach the Claude API. Nothing there.*

You won't find it on the role, because the flag applies to the whole AWS account. Open **IAM** in the AWS console, choose **Account settings**, and enable **Outbound web identity federation**. It starts out off, so somebody has to turn it on deliberately.

Claude Workload Identity Federation through AWS STS relies on this setting. While it remains disabled, calls to `GetWebIdentityToken`, the STS API that issues the identity token you exchange for Claude API access, fail with `OutboundWebIdentityFederationDisabledException`. The role-level step is separate: the role needs a policy allowing `sts:GetWebIdentityToken`.